**Which port does the `claude` process listen on?**

*I'm hosting an agent with the Claude Agent SDK and want to point my load balancer at the CLI process that the SDK starts. I can't find its port anywhere.*

It has none. The `claude` CLI subprocess, which the SDK spawns when your code calls `query()`, does not listen on the network. The SDK talks to it over stdio.

Inbound traffic goes to your own application. Expose an HTTP or WebSocket port on the container, have your application accept client requests on that port, and call the SDK from inside your request handling. Point the load balancer at your application's port, and the subprocess stays an internal detail behind it.